At least 90 days is how long a provider of a constrained product approved through Anthropic's Cyber Verification Program must keep its record of Program Model calls. Every invocation goes into that record, and each entry must be traceable to the Approved End Customer and to the individual user behind it. Keeping logs is paired with a duty to watch the offering for misuse on a continuous basis. These duties fall under misuse monitoring for Constrained Offerings in the Anthropic Cyber Defender Program Requirements.